Asking an AI tool for statistics help, Ravi keeps getting explanations pitched at the wrong level, some far too basic and some beyond his course. He has never told it what he studies.

The self-reflection exercise in Claude Academy's AI Fluency for Students course, done before engaging with AI, includes an area called academic context. It asks what the student is studying and at what level (major, year, specific courses), which subject areas are strongest and weakest, what types of assignments are typical, and what the academic goals are for this term and beyond. Ravi might note: third-year psychology, strong in writing, weak in statistics, mostly lab reports, hoping for graduate school. His answers feed a personal learning context document that he can reuse in future AI collaborations, taking care to protect his privacy and that of others.